**Who keeps the map from tags to nodes**

Your application is responsible for knowing which page node a tag such as `[ref_2]` stands for in the Claude API's browser use tool (`browser_toolset_20260801`). It hands out the tags in `read_page` and `find` output and records an accessibility-node ID, a stored selector or something equivalent for each. Later, `{"type": "ref", "ref": "ref_2"}` may arrive as the target of a click, `hover`, `scroll_to`, `form_input` or `file_upload`, or `ref_2` may be the `ref` parameter of a `read_page` subtree read. The executor looks up the node and acts on it. These tags are element references.